A property manager's assistant is getting three new abilities: emailing tenants, editing the lease database and returning deposits. The developer assumed the SDK would stop for confirmation somewhere, and is surprised that a test email went out immediately.

The assistant runs on the tool runner, a beta feature of the Claude SDKs. The runner executes a tool function automatically whenever Claude requests it. That is a security risk for tools with side effects, and all three additions qualify: sending email, modifying a database and making a financial transaction.

Such tools need two safeguards. Validate the inputs, for example by checking that the deposit amount matches the lease record. Then put destructive operations behind human approval. The manual agentic loop, in which the application's code runs each tool call, is the fit for this, with the approval check inline before the function is called. An app staying on the runner needs its SDK's specific gating method.